**Q: New to Zoom's API here. To know when a meeting starts or ends, I assume I have to keep calling the API and checking?**

The meeting-lifecycle example in the partner-built Zoom plugin (anthropics/knowledge-work-plugins) points to a different approach. It says to set up webhooks to receive real-time events for the meeting lifecycle. A webhook is an endpoint on your own server that receives an event when something happens, such as `meeting.started` when a meeting begins or `meeting.ended` when it finishes. The meeting-lifecycle example includes a list of key events, a sample payload and a short Express.js handler. For the full implementation it refers readers to the plugin's Webhook Server Example, the file `webhook-server.md`.